Warehouse supervisors at a robotics manufacturer use one Slack channel for terse shift handovers and would rather not have Claude in it for now. The developer's first idea is to read the channel's whole configuration, flip one value and write everything back, so that the custom instructions survive.

That round trip isn't needed. In the Claude Tag API (beta, Claude Enterprise organizations only), an update carries the channel's `slch_` ID and only the settings to change, and the rest keep their values. With the Python SDK and an Enterprise Admin API key in `ANTHROPIC_API_KEY`:

```python
client = anthropic.Anthropic()

channel = client.beta.organization.claude_tag.slack_channels.update(
    "slch_011CZkZmRt4vNq8sHbYw2KdX",
    settings={"enabled": False},
)

print(channel.settings.enabled)
```

Setting `enabled` to `false` turns Claude off in that channel, and the instructions stay as they were. In C# and Go, the field is named `Enabled`.